**Not available during a repository fix**

**Not available** is the availability value that hides a repository-synced plugin in a Claude Team or Enterprise organization while its repository is being fixed. Members stop seeing the plugin and Claude stops loading it for them, including members who had it installed. If the plugin's folder is inside another plugin's folder, the outer plugin needs **Not available** too. On Enterprise, so does any group with its own **Group access…** setting for the plugin, because that setting replaces the organization-wide one for the group's members. The Owner restores availability once the fix has synced.